"Claude Code for Service Delivery: Learn from Boris Cherny, Head of Claude Code" is a webinar from Anthropic that is available on demand. The session is dedicated to professional services delivery teams. Boris Cherny leads it, and part of the program is set aside for Q&A with him so that attendees can hear the latest on Claude Code. Two other Anthropic speakers are featured alongside him: Janak Sevak of Applied AI and Katey Gama of GTM, Industries.